`OTEL_RESOURCE_INCLUDE_HOST=1`, when placed in Claude Code's managed settings, adds the machine's name (`host.name`) and ID (`host.id`) to the OpenTelemetry export without any notice to the people using those machines. The administrator who sets it there should tell them that these two attributes are being exported. The values can be personal: host names often contain a person's name, and `host.id` is a lasting identifier for the machine. Without the variable, Claude Code includes neither attribute.